# Decision guide: pass the Claude API credential in code, or let the SDK find it?

This guide covers the Anthropic SDKs for Claude API version `2026-10-21`: C# v13, Go v2 and Java v3.

## Pass it in code when the environment must not override your choice

- **Go:** one credential option on `anthropic.NewClient` is taken as given, and no credential is read from the environment or from disk. That reverses v1 for `option.WithConfig`, `option.WithProfile` and `option.WithFederationTokenProvider`, which lost to `ANTHROPIC_API_KEY` and `ANTHROPIC_AUTH_TOKEN`.
- **Java:** a credential on the builder is the only one used, whether `fromEnv()` runs earlier or later. v2 could send what `fromEnv()` found alongside your credential or in its place.

```go
client := anthropic.NewClient(option.WithProfile("work"))
```

## Pass nothing when each deployment supplies its own

- **C#:** the search happens at first use. A nonexistent `ANTHROPIC_PROFILE` gets past the constructor and throws on the first request. Empty `ANTHROPIC_API_KEY` and `ANTHROPIC_AUTH_TOKEN` values are regarded as unset.
- **Java:** call `fromEnv()`. It also considers the system properties `anthropic.apiKey` and `anthropic.authToken`. A blank (empty) key or token is skipped wherever it comes from, whereas v2 used the empty value.
- **Go:** `NewClient` already applies `anthropic.DefaultClientOptions()`. Passing that function's result yourself is a mistake, because the credential it discovers is then treated as one you supplied.

## Pass it on the request when a single Go call differs

A Go credential option attached to a request overrides the client's credential for that request only:

```go
client.Messages.New(ctx, params, option.WithAuthToken(token))
```